`chat_cowork_unified` is the product value that the Claude Enterprise Analytics API uses for Chat and Cowork unified, which brings Cowork's features into claude.ai chat. Most activity in that experience is reported under this value, not under `chat` or `cowork`. A cost or usage report that is filtered by product omits the usage unless the `products[]` list includes it:

```
products[]=chat_cowork_unified
```